The `anthropic_service_account` resource in the Anthropic Terraform provider (public beta) has three optional arguments: `deletion_protection`, `organization_role` and `description`. The first is a Boolean that decides whether Terraform refuses to destroy or replace the service account. The second is a String for the org-level role. The last, `description`, is a String that holds optional free text.